Productive's connector on the Claude marketplace lists 17 tools in all. Nine are resource and report tools. The remaining eight are `get_current_person_and_organization`, `load_skills`, `perform_action`, `productive_domain`, `read_file_from_url`, `search_organization_data`, `search_project_data` and `search_records`. The connector gives Claude access to a user's workspace in Productive, an agency management platform for projects, time tracking, budgeting and invoicing.